`create()` on `client.messages()` sends a message request to the Claude API in the Anthropic Rust SDK (beta), and the call is awaited. Its argument, the `MessageCreateParams` value, can be passed by value or by reference:

```rust
// By value
let message = client.messages().create(params).await?;
```

```rust
// By reference
let reply = client.messages().create(&params).await?;
```

The reference form appears in multi-turn code, where the same parameters are extended afterward and sent again.